**Drawing on past evaluations and procurement policy**

Earlier vendor evaluations, existing contracts and performance reviews can inform a new assessment, and so can an organization's procurement policies and approval thresholds. Searching for the first group and pulling the second happens only if a knowledge base is connected. Under that condition, both are steps taken by `/vendor-review`, the vendor evaluation skill in the Operations plugin of Anthropic's GitHub repository anthropics/knowledge-work-plugins.